**Minimal Python example for auto-compaction on Claude Opus 5.6?**

Here is threshold compaction, the beta feature that summarizes older context at a token threshold, using the Python SDK:

```python
client = anthropic.Anthropic()

messages = [{"role": "user", "content": "Help me build a website"}]

response = client.beta.messages.create(
    betas=["compact-2026-01-12"],
    model="claude-opus-5-6",
    max_tokens=16000,
    messages=messages,
    context_management={"edits": [{"type": "compact_20260112"}]},
)

messages.append({"role": "assistant", "content": response.content})
```

The `betas` list carries the beta header, and the `compact_20260112` edit enables the feature, by default at 150,000 input tokens. The last line keeps the response, along with any `compaction` block containing the summary, in your history so that the conversation can continue.